**Q: If the sample size calculation errors out during Step 4 of the clinical-trial-protocol skill, the whole protocol run stops dead, doesn't it?**

It doesn't stop. Step 4 of the clinical-trial-protocol skill, in Anthropic's anthropics/life-sciences repository, has Claude show a warning and fall back to a pattern-based approach, taking the enrollment target from similar trials found in Phase 1. The warning reads:

```
Warning: Sample size calculation could not be performed.
Error: [error message]

Falling back to pattern-based approach using similar trials from Phase 1.
⚠️  IMPORTANT: Sample size requires biostatistician review and validation.

Proceeding with protocol generation using enrollment target from similar trials.
```

Protocol generation continues, and the warning states that the sample size requires biostatistician review and validation.